# The Claude Code Champion Role

A rollout announcement alone rarely gets a team to use a new developer tool. Adoption of Claude Code usually follows when one engineer uses it well, talks about it openly, and makes it easy for others to follow. That engineer is called a champion. The Claude Code champion kit, a guide in the Claude Help Center, is written for this person. It explains the champion behaviors and adds a thirty-day playbook, guidance for responding to common concerns, and a quick-reference sheet to hand to colleagues. Its contents are patterns to pick from, and nobody is expected to complete them as a checklist.

The role is made of three behaviors that reinforce one another: sharing what you discover, being the person people ask, and growing the circle of active users. A champion multiplies the effect of work they already do and is not a help desk.

**Sharing discoveries.** The champion posts prompts, screenshots and small wins from their own work in places the team already reads: an engineering channel, a standup thread, or a pull-request description. These persuade better than external documentation, because colleagues see Claude Code applied to problems they also have.

**Being asked.** When a colleague wants to know how something was done, the champion replies with the actual prompt. The colleague can then apply it directly to their own task.

**Growing the circle.** A few lightweight recurring habits keep momentum going when the champion's attention is elsewhere.

The first two behaviors address the most common reason adoption stalls, which is that people do not know where to start. Documentation can describe what is possible. An example from a trusted colleague, drawn from the same codebase, workflows and constraints, is what moves someone from curiosity to a first attempt.